**Q: After my server fetches the outside data Claude asked for, who writes the reply to the user's question? Do I have to compose it from the raw results myself?**

Claude writes it. Tool use with Claude on Amazon Bedrock ends with a step called the final response. Once your server has retrieved the requested information and sent it back, Claude uses that external data to provide a complete, informed answer to the original question. If the user asked about the weather, Claude combines the question with the fresh weather data your server returned and gives an accurate, current response. This is the last of four steps, following the initial request, Claude's tool request and your server's data retrieval.